**Q: I put "skip lockfiles" and "five nits max" in our review skill, and `REVIEW.md` includes the skill. Why are reviews still posting a pile of nits?**

Those two instructions are in the wrong file. Claude Code's Code Review doesn't accept text from an included skill as the reason to exclude findings or to cap Nits, meaning the number of Nit comments in a review. Move them into `REVIEW.md` or into a file beside it that `REVIEW.md` includes:

```markdown
# Review instructions

Report at most five Nits per review.

Do not report findings in any `*.lock` file.

@.claude/skills/api-review/SKILL.md
```

The skill can keep its other guidance. Keep `REVIEW.md` on a protected default branch, where reviews honor exclusions and Nit caps from the root file.